`block.input` on a `ToolUseBlock` in the Python Claude Agent SDK holds a tool call's arguments exactly as the model emitted them. On a `TaskCreate` block, `subject` is the new todo's title. On a `TaskUpdate` block, `status` is the new state, and the task ID may arrive as `taskId`, `id` or `task_id`, so all three keys should be tried. These blocks exist only in sessions that have the Task tools.

```python
if block.name == "TaskCreate":
    title = block.input.get("subject", "")
elif block.name == "TaskUpdate":
    status = block.input.get("status")
    task_id = (
        block.input.get("taskId")
        or block.input.get("id")
        or block.input.get("task_id")
    )
```